**Users complain that our Claude assistant is slow, though quality is fine. Is an eval-driven improvement loop any use for that?**

Yes. A hill-climb (run a fixed eval, change the app, run it again) can target efficiency instead of quality. The `/claude-api hillclimb` workflow offers two such goals, cutting latency and cutting cost per request, and both hold the headline metric within noise of the baseline.

One setup step comes with the choice. The `perf_fields` entry in the climb's state file, `_state.json`, must include `latency_s` for a latency goal or `cost_usd` for a cost goal. That applies even if nobody picked the field as a display column when the eval was built, because the goal forces the column. In your case, confirm that `latency_s` is listed before the loop starts.